# Questions and answers: coordinating work and sharing extensions in Claude Code

**How does a dynamic workflow relate to a subagent?**
A subagent is a worker that runs its own loop in an isolated context and returns a summary. A dynamic workflow drives many of those subagents from one script. Claude writes the script, and the workflow returns a single result.

**I have two Claude Code sessions open. Can Claude in one of them tell the other something?**
Yes. Cross-session messaging is the feature that lets Claude message your other sessions, carrying a message from one of them to another.

**Are dynamic workflows and cross-session messaging alternatives to each other?**
They serve different needs. A dynamic workflow coordinates many subagents under one script, while cross-session messaging communicates between sessions that belong to you.

**What is a plugin for?**
A plugin bundles a feature set so you can share it. Some capabilities depend on installing one: the LSP tool behind code intelligence, which connects Claude to a language server, is inactive until you install a code intelligence plugin for your language.

**How is a marketplace different from a plugin?**
The plugin is the bundle of features. A marketplace works one level up, hosting and distributing collections of plugins.

**Where do I learn to set these up?**
Dynamic workflows, cross-session messaging, plugins and marketplaces each have a separate guide that covers setup instructions, examples and configuration options. The same is true of CLAUDE.md, Skills, subagents, MCP and hooks. If you are new to Claude Code, begin with CLAUDE.md for project conventions and add other extensions as specific triggers come up.